For a session to start on a timer, Claude Managed Agents (beta) must know in advance which agent to run, in which environment, and with which optional extras such as files, GitHub repositories, memory stores or vaults. It also needs the timing and the opening events, given as `schedule` and `initial_events`. The single object that packages all of this configuration is called a deployment.